# Settings review: keeping Claude Desktop on 3P extensions out of terminal Claude Code

**Goal of the change.** An organization runs Claude Desktop on third-party (3P) 20.24353.0 and Claude Code 2.1.359 in terminals, with the same model provider and account in both. It doesn't use the Enterprise Admin Console. The administrator wants nothing from Claude Desktop to carry over into the terminal.

**Proposed values in Claude Code managed settings:**

| Key | Proposed |
| - | - |
| `syncClaudeAiSkills` | `false` |
| `disableClaudeAiConnectors` | `false` |

**Comment 1: the change is needed.** With Claude Desktop 20.24353.0 or later, Claude Code 2.1.359 or later in a terminal loads the user's skills and plugins from Claude Desktop when provider and account match. Because this organization isn't on the Enterprise Admin Console, Claude Code can load its remote managed MCP servers too.

**Comment 2: a key is missing.** Add `syncClaudeAiPlugins` and set it to `false`.

**Comment 3: one value is inverted.** `disableClaudeAiConnectors` must be `true`. The two sync keys take `false`, and the disable key takes `true`.

**Corrected values:**

| Key | Value |
| - | - |
| `syncClaudeAiSkills` | `false` |
| `syncClaudeAiPlugins` | `false` |
| `disableClaudeAiConnectors` | `true` |

**Comment 4: MCP servers have other routes inside the app.** Users of Claude Desktop on 3P can't add remote MCP servers from the app's settings, and they can't install desktop extension files (`.mcpb`). A plugin that a user installs can still include remote servers, however. A Code session in Claude Desktop can also load servers that the user defines in Claude Code's own configuration: `~/.claude.json`, a project's `.mcp.json`, or `claude mcp add`.